The `user` message after a `wait` call can hold more than the wait answer. With async tools on the Messages API (Claude Opus 4.8 and newer models), it can also carry the late final result of an earlier call, meaning a result that comes after the call's first answer and ends the call. In this `run_tests` example, the result for `wait` (`toolu_02`) is first and the test outcome (`toolu_01`) follows.

```json
{ "role": "user", "content": [
  { "type": "tool_result", "tool_use_id": "toolu_02", "content": "A result arrived." },
  { "type": "tool_result", "tool_use_id": "toolu_01", "content": "227 passed, 1 failed: test_login" }
] }
```